**Choosing a Knock plugin skill by the situation at hand**

The Knock plugin for Claude, found in the plugin marketplace on claude.com, bundles skills for building notifications with Knock. This guide matches four developer situations to the skill whose description fits.

**The codebase already sends messages through another system.** Choose `knock-migrate-to-knock`. It investigates the messaging infrastructure present in the code and recommends how that infrastructure maps to Knock. It is intended for moves from Braze, Courier, Customer.io, Iterable or SendGrid, and also from custom notification code.

**The team wants to know where new messages could help.** Choose `knock-lifecycle-opportunities`. It scans the product's codebase for moments of activation, engagement and retention, then recommends lifecycle messaging opportunities. Typical targets are onboarding, churn, trial and habit-forming notification candidates.

These two skills both examine a codebase, so the deciding question is what to look for. The migration skill studies messaging that exists already, and the lifecycle skill looks for moments in the product that could become messages.

**The work is in a web app's interface.** Choose `knock-in-app-ui`. It offers guidance on implementing Knock in-app UI in a web app, and it concentrates on Knock guides in React: setting them up, rendering them and debugging them.

**The work is at the command line.** Choose `knock-cli`. It holds guidelines for working with the Knock CLI, the command-line tool used here to manage a Knock project's workflows, templates and other notification resources.